**Q: Planning a tree on Claude Managed Agents: the coordinator spawns copies of itself per region, and each copy spawns more copies per country. Workable?**

The second level won't work. A copy created from a `{"type": "self"}` roster entry in a Managed Agents multiagent session (beta) inherits the coordinator's model, system prompt and tools, with one thing removed: the ability to delegate further. A regional copy therefore has to do its whole task itself.

Flatten the plan so the coordinator does all the splitting. It can give each copy a self-contained task, whether that is one region or one country, and combine what they report. Every copy works in its own thread, a context-isolated event stream with a fresh context window, and threads run in parallel in the same container.